**Only 20 skill versions returned. Is that a cap?**

*Listing versions for my skill on the Claude API, I get 20 back. The skill has more. Hard limit?*

Twenty is the default page size, not a ceiling. `GET /v1/skills/{skill_id}/versions` (List Skill Versions) takes an optional `limit` query parameter that controls how many results come back per page. It accepts a number from 1 to 1000, and 20 applies when you leave it out. To ask for 100 at a time:

```bash
curl "https://api.anthropic.com/v1/skills/$SKILL_ID/versions?limit=100" \
    -H 'anthropic-version: 2026-10-21' \
    -H "Authorization: Bearer $ANTHROPIC_API_KEY"
```

Anything beyond one page is fetched by sending the response's `next_page` token as the `page` query parameter.